A key lacking both `read:compliance_org_data` and `read:org_audit` is the usual cause when the Compliance API's Security posture endpoint answers 403 `permission_error`, and either scope resolves that. A key that is absent, unrecognized, or neither a Compliance Access Key nor an Admin API key yields 401 `authentication_error` until `x-api-key` holds a valid Compliance Access Key. A query parameter, a missing or invalid `anthropic-version`, or a parent organization without the Compliance API enabled yields 400 `invalid_request_error`, where `error.message` names the fix. All three come in the standard Compliance API error body.